Claude API batch processing is meant for requests that have no person waiting on the reply. Typical candidates are evaluation runs, backfills and scheduled jobs, all of which can tolerate delayed output in return for 50% off every token in the request. Results are delivered asynchronously within 24 hours, and that window is an expiry, not an SLA (service-level agreement), so it is no delivery promise to build a product around. Anything user-facing should keep using synchronous requests. Batch processing is also not available for Managed Agents sessions.